**Q: Reviewing a Zoom PKCE pull request. What are the usual mistakes to look for?**

The Zoom plugin's PKCE guide in Anthropic's knowledge-work-plugins repository lists three. The first is not storing the `code_verifier`, the random secret created at the start of the flow; a typical sign is a callback that generates a fresh verifier instead of reading the saved one. The second is using the less secure `plain` value for `code_challenge_method` instead of `S256`, which hashes the verifier with SHA256. The third is exposing the `code_verifier`, for example by adding it to the authorization URL. The guide's wrong versions look like this:

```javascript
const { code_challenge } = generatePKCE(); // in the callback: new verifier
code_challenge_method: 'plain'
authURL.searchParams.set('code_verifier', verifier);
```